**Is `fallbacks` something I can skip in new Claude Fable 5.2 code until refusals become a problem?**

You can technically omit it, but the recommended default is to include it from the start. A refusal fallback lets another model take over a request that was refused. On the Claude API these fallbacks are opt-in, and without them a refused request simply stops. For that reason, new `claude-fable-5-2` code should carry the server-side `fallbacks` parameter by default. In the Anthropic Ruby SDK, it is a beta feature: it goes on the beta messages call with the beta header `server-side-fallback-2026-07-01`, as in `fallbacks: [{model: "claude-opus-4-8"}]`. On providers without server-side support, leave `fallbacks` out and have the SDK retry through `Anthropic::BetaRefusalFallbackMiddleware`.